# Design note: a long-running host on the Claude Agent SDK for TypeScript

This note records what the SDK handles for a service that keeps sessions open for a long time, and what the service must handle itself.

**Startup.** The host cannot assume that MCP (Model Context Protocol) servers are connected when a session begins. A breaking change in 0.3.142 made background connection the default, so a slow server appears in `init` with `status: "pending"` until it is ready. The host marks only the servers needed in turn 1 with `alwaysLoad: true`. The broader alternative, `MCP_CONNECTION_NONBLOCKING=0`, restores the earlier wait of up to 5 seconds ahead of the first query.

**Mid-session MCP drops.** For MCP servers proxied through claude.ai, version 0.2.119 added reconnection after a transport-stream abort in long-running sessions.

**Repeated initialization.** Sending the `initialize` control request twice is safe from 0.3.161 onward. That release made it idempotent, so the second call gets the same success payload where it formerly got an `Already initialized` error. The host should also look at `pending_permission_requests`, an optional field that the release added to `ControlResponse` to mirror `ControlErrorResponse`.

**Transcript mirroring.** The host copies transcripts to external storage with a `SessionStore`, passed through the `sessionStore` option that 0.2.113 introduced as alpha. Version 0.2.119 gave failed `SessionStore.append()` calls up to 3 retries with short backoff. If they all fail, the SDK drops the batch and emits `mirror_error`, so the host treats that message as a gap in the stored transcript.